Mei inherited a data-cleaning agent built on the Anthropic TypeScript SDK's beta tool runner. She wants to pick the moment when its history gets summarized, so she adds `runner.compactBeforeNextTurn()` with the `compact-2026-09-04` beta. The call throws immediately.

The cause is in the params that the previous developer left: `context_management` contains a `compact_*` edit. `compactBeforeNextTurn()` throws whenever such an edit is present. The conflict is caught in the other order too. If a compaction is already scheduled and code adds a `compact_*` edit through `setMessagesParams()`, that call throws.

To schedule compactions herself, Mei removes the `compact_*` edit from `context_management` and avoids adding one while a compaction is pending. She can keep `context_management` otherwise. The API doesn't accept it together with `compaction`, so the runner leaves it out of the compaction request and sends it again afterwards.